# Comparison: three limits in Claude Code 2.1.89 and 2.1.91

Claude Code applies limits to what its extensions return and to how long it waits for them. Three such limits were set or made adjustable in versions 2.1.89 and 2.1.91. Two involve MCP servers, which provide additional tools, and one involves hooks, which run on events in a session.

| Subject | Version | Figure | Effect |
|---|---|---|---|
| Hook output | 2.1.89 | Over 10,000 characters | Saved to disk, with a file path and a 2,000-character preview |
| MCP tool results | 2.1.91 | Up to 500K | Larger results pass through without truncation |
| `--mcp-config` connections | 2.1.89 | 5 seconds | Wait is bounded |

The two size rules move in opposite directions. The hook change keeps long output out of the context: where it was once injected directly, it now goes to a file. The MCP change lets more through. Through the annotation `_meta["anthropic/maxResultSizeChars"]`, the handling of tool result persistence can be overridden so that something as large as a database schema arrives whole.

The third limit concerns time. Before 2.1.89, connecting to `--mcp-config` servers blocked on the slowest one, and that release capped the wait at 5 seconds. For `-p` mode there is also a way to remove the wait altogether, which is to set `MCP_CONNECTION_NONBLOCKING=true`.